**Q: I've got a JWT for the Zoom Meeting SDK on Linux. Which call do I use to authenticate, and how can I check the result afterward?**

Use the `IAuthService` interface. `SDKAuth(AuthContext&)` authenticates with a JWT, and `GetAuthResult()` reports the auth status as an `AuthResult`. To receive callbacks, register a listener with `SetEvent(IAuthServiceEvent*)`. The Zoom plugin's Meeting SDK Linux reference (anthropics/knowledge-work-plugins) lists seven methods:

| Method | Purpose | Returns |
|---|---|---|
| `SetEvent(IAuthServiceEvent*)` | Set auth callback | `SDKError` |
| `SDKAuth(AuthContext&)` | Authenticate with JWT | `SDKError` |
| `LogOut()` | Log out | `SDKError` |
| `GetAuthResult()` | Get auth status | `AuthResult` |
| `GetSDKIdentity()` | Get SDK identity | `const zchar_t*` |
| `GetAccountInfo()` | Get account info | `IAccountInfo*` |
| `GetLoginStatus()` | Get login status | `LOGINSTATUS` |